`ant.sh`, the curl install script for the `ant` CLI, can be run on a Windows computer from inside Windows Subsystem for Linux (WSL):

```bash
curl -fsSL https://platform.claude.com/install/ant.sh | sh
```

`ant` is the tool that signs you in to the Claude API. One condition comes with this setup: if you sign in inside WSL, run your code inside WSL also, so that it finds your sign-in.